`connector_text`, `redacted_thinking` and `thinking` are three block types that can sit in the earlier turns of a Claude conversation. A retry that redeems a fallback credit token (the beta in which a refusal's token is redeemed on a fallback model) should send them along in `messages`. Don't remove them: the API handles these blocks, and `messages` is among the fields that must match the refused request.